A team lead wants a chat message after each agent run, something like "settings.py: 12 lines added, 3 removed." His first plan is to count lines himself after every save.

With the Claude Agent SDK for Python, the output of the `Write` tool (the tool that writes content to a file) can include `gitDiff`, an optional git diff summary for that file. It holds `filename`, `status` (`"modified"` or `"added"`), the integers `additions`, `deletions` and `changes`, the `patch` string, and `repository`, which is the GitHub owner/repo when available and `None` otherwise.

```python
def summarize(output: dict) -> str | None:
    diff = output.get("gitDiff")
    if diff is None:
        return None
    repo = diff.get("repository") or "unknown repo"
    return f"{repo} {diff['filename']}: +{diff['additions']} -{diff['deletions']}"
```

His code has to handle both gaps: a missing summary and a missing repository name.